**Decision order for a setup script that hits a blocking scan**

*I'm automating setup of a Claude Plugins API release pipeline. My draft uploads a fresh version whenever the content scan blocks. Reasonable?*

Move the upload to the end, because members can lose a plugin that isn't pinned yet after an upload. Take the first case that fits:

1. Another stored version has the content you want served. Repeat the step **Check the scan of the version you want served** for that version.
2. The plugin is not pinned, and the scan does not withhold its served version. Complete setup with the served version, then upload the new one through the pipeline's steps for each new build.
3. Neither applies. Upload a new version and repeat the scan check for it.